**Opening an issue straight from Claude's reply**

Priya maintains an open-source charting library. Each time Claude points her to an issue during a Claude Code session, she copies the number, switches to her browser and types the address by hand.

She can skip that. In an interactive Claude Code session, issue reference links make Claude's mention of an issue clickable when it is written as `owner/repo#123`: an owner name, a slash, a repository name, then `#` and the issue number. Clicking the reference opens the issue.

One condition applies: the terminal must support hyperlinks. If Priya's terminal does but Claude Code fails to detect it, she can set `FORCE_HYPERLINK` to `1`. Whether a link appears also depends on where her own repository is hosted. A remote on github.com, GitHub Enterprise or gitlab.com gets links, while one on bitbucket.org, codeberg.org or gitea.com does not.